Before planning season, a product designer named Wei wants to ask questions about research notes that live in Notion. She has just joined the team's Slack channel and has no idea whether Claude can reach those notes from there. Her first plan is to try a few questions and guess from the replies.

Guessing is unnecessary with Claude Tag, Claude addressed as `@Claude` in Slack. A connection is a link between the channel and an outside tool such as Google Drive, Notion or Confluence, and Wei can check which ones the channel has by posting this message in it:

```text
@Claude what can you access from this channel?
```

If Notion turns out to be absent, the fix goes through an admin, who can add a connection that the channel is missing.